**Q: I saw a "matter-workspace" skill in the ip-legal plugin. What is it for, and who needs it?**

The matter-workspace skill is part of the ip-legal plugin (the IP Counsel Plugin) in Anthropic's claude-for-legal GitHub repository. It manages matter workspaces, and each workspace keeps one client's or engagement's context separate from every other. The intended users are practitioners in multi-client private practice, whether solo, small firm or large firm, who work across many matters and need context from one matter not to leak into another. The skill is also used when a substantive skill needs to know which matter it is working in. It describes itself as "the thin file-management layer" that makes this separation true.